**`API_TIMEOUT_MS` and `ANTHROPIC_BASE_URL` in Desktop local sessions**

`API_TIMEOUT_MS` and `ANTHROPIC_BASE_URL` are two of the environment variables that Claude Desktop sets itself for local sessions in the Code tab, meaning sessions that run on your own machine. They are not the only ones Desktop sets. Because Desktop supplies these values, setting either variable yourself leaves your local sessions unchanged. A settings file doesn't get around this: in a local session, Claude Code ignores a value for either variable that comes from one.